Three candidate prompts for a bedtime-story app built on Claude score 97%, 98% and 98% against the stories saved from the first version. The developer can't rank them and plans to overwrite the saved stories with the best recent batch.

Those saved stories are the frozen reference of a pairwise eval, in which a judge picks the better of a variant's fresh output and the stored one. When a variant saturates near 100% against that reference, the metric has stopped discriminating, and a tougher opponent is needed.

Overwriting is the wrong way to get one. The saturating variant's outputs should be frozen as a *second* reference, while the original stays in place. From then on, each new variant is judged against both sets, and both win-rate columns are carried forward: one against the first version's stories and one against the newer, stronger set.